**I'm setting up the Claude Code Action for the first time. My understanding is that the API key belongs in GitHub Secrets and shouldn't be pasted into the workflow file. Did I get that right?**

Yes. The FAQ for anthropics/claude-code-action says to use GitHub Secrets for API keys, and adds "never hardcode them". In practice, the workflow refers to the secret by name, so the key's value does not appear in the file. The FAQ's own examples pass the key to the `anthropic_api_key` input this way:

```yaml
- uses: anthropics/claude-code-action@v1
  with:
    anthropic_api_key: ${{ secrets.ANTHROPIC_API_KEY }}
```